**Q: When I write the body of a command file for a Cowork plugin, that text is a message the user reads, so I should explain to them what the command will do. Right?**

No, the audience is Claude. The rules for legacy commands (Markdown files under `commands/`) in Anthropic's create-cowork-plugin skill state that commands are instructions for Claude, not messages for the user, and should be written as directives. The skill's example command opens with an order, where `@$1` includes the file given as the first argument:

```markdown
Review @$1 for security vulnerabilities including:
```

It closes the same way: "Provide specific line numbers, severity ratings, and remediation suggestions." When a command needs to point at another file in the plugin, the rules say to use `${CLAUDE_PLUGIN_ROOT}`, the plugin directory, so that the reference is portable.